**One line of instructions or a list of blocks**

Two colleagues at a pottery studio disagree about their class booking bot. One gives Claude its standing instructions as a single sentence, the other as a list of text pieces, and each suspects the other's C# code is wrong.

Both are valid. In the Claude C# SDK, these standing instructions are the system prompt, set through the `System` property. Its type is `MessageCreateParamsSystem?`, a nullable union that accepts either a `string` or a `List<TextBlockParam>`.

```csharp
// Plain string
System = "You book pottery classes for the studio.",

// List of text blocks
System = new List<TextBlockParam> {
    new() { Text = "You book pottery classes for the studio." },
},
```

The string is the shorter form. The list form gives each block its own properties, including `CacheControl` for prompt caching, and it must be written as a concrete `List<TextBlockParam>`.